# Letter to a new teammate: one version string, two places to put it

Welcome aboard. You'll call Claude on Amazon Bedrock's `bedrock-runtime` endpoint from shell scripts and from Rust, and the value `bedrock-2023-05-31` shows up in both, in different positions.

In a raw InvokeModel request, it is a field of the JSON body named `anthropic_version`, next to `max_tokens` and `messages`. Everything else is spelled out by hand too. The region `us-west-2` occurs in the host and again in the SigV4 signing scope, and the model ID sits in the path. Your AWS key pair goes to `-u`, the session token goes in `x-amz-security-token`, and the content type is declared as JSON.

```bash
curl https://bedrock-runtime.us-west-2.amazonaws.com/model/us.anthropic.claude-opus-5-6/invoke \
  --aws-sigv4 "aws:amz:us-west-2:bedrock" \
  -u "$AWS_ACCESS_KEY_ID:$AWS_SECRET_ACCESS_KEY" \
  -H "x-amz-security-token: $AWS_SESSION_TOKEN" \
  -H "content-type: application/json" \
  -d '{"anthropic_version": "bedrock-2023-05-31", "max_tokens": 1024,
       "messages": [{"role": "user", "content": "Hello, world"}]}'
```

With the Anthropic Rust SDK, the value is a default header called `anthropic-version`, with a hyphen, set on the client builder. It is required whenever the model is numbered 4.6 or lower. That covers Claude Opus 4.6 under either ID, `us.anthropic.claude-opus-4-6-v1` (US regional routing) or `global.anthropic.claude-opus-4-6-v1` (global routing). Such models don't support API version `2026-10-21` on Bedrock and can respond to it with a 400 error.

```rust
use anthropic::{
    platforms::bedrock,
    types::messages::{MessageCreateParams, MessageParam},
};

#[tokio::main]
async fn main() -> anthropic::Result<()> {
    let client = bedrock::ClientBuilder::from_env()
        .region("us-west-2")
        .default_header("anthropic-version", "bedrock-2023-05-31")
        .build()?;

    let model = "us.anthropic.claude-opus-4-6-v1";
    let params = MessageCreateParams::builder()
        .model(model)
        .max_tokens(256)
        .messages([MessageParam::user("Hello, world")])
        .build();
    let message = client.messages().create(params).await?;
    Ok(())
}
```

Notice that the client's `.build()?` can fail and the send is awaited, while the parameter builder ends in a plain `.build()`.